The moment at which the HTTP body gets read separates two ways of reaching the HTTP response in the Anthropic Python SDK. Reading it all as the request is made is how `.with_raw_response` works, unless the method streams its result (for example with `stream=True`). Reading on demand is the behavior of `.with_streaming_response`. There the body is read only once you ask for pieces (`.iter_lines()`, `.iter_text()`, `.iter_bytes()`), for the whole body (`.json()`, `.text()`, `.read()`), or for the method's usual return object (`.parse()`).